**Which organizations can manage an IP allowlist through the Claude API**

An organization managed through a cloud provider cannot manage its allowed IP ranges with this Claude API feature, because the feature is not offered to such organizations. A Claude Enterprise organization or a Claude Console organization can. The feature is the IP Allowlist API, which is still in beta, and one of its methods is Replace IP Allowlist at `POST /v1/organizations/ip_allowlist`.